**An unmatched `--transform` does not undo the request**

When `--transform` finds no match in a response body, `ant`, the Claude API's command-line tool, exits with code 1, but by then the request has already been sent. A command that creates or changes a resource has therefore still done so. Below, the GJSON path is wrong and the command fails, yet the agent (a beta resource) is created.

```bash
ant beta:agents create \
  --name "My Agent" \
  --model '{id: claude-opus-5-6}' \
  --transform idd
```